`balanceRollupSettings` is an argument of the TRES `setPlatformSettings` mutation that enables balance rollup, meaning balance-diff-based activity tracking for specific assets. Its `assetIdentifiers` list can hold `"native"` for the chain's native asset or contract addresses for tokens. This TRES MCP GraphQL API example sets a `DAILY` interval for one wallet on Arbitrum:

```graphql
mutation {
  setPlatformSettings(
    platform: ARBITRUM
    internalAccountId: 714128
    balanceRollupSettings: {
      assetIdentifiers: ["native"]
      interval: DAILY
    }
  ) {
    settingsId
    platformSettings {
      balanceRollupSettings { assetIdentifiers interval }
    }
  }
}
```